What should go back for the steps that never ran? A developer asks this while building a bot that enters race results into a desktop timing program. Claude Sonnet 5.5 sent four actions in one turn, the second failed, and his code replied to only two.

The computer use tool (`computer_toolset_20260801`) calls such a turn a batch action, and every `tool_use` block in it gets a `tool_result`. The failed action gets its own error message. The third and fourth aren't run, and each is answered with `is_error` set and the halt text, shown here in Python:

```python
result = {
    "type": "tool_result",
    "tool_use_id": block.id,
    "toolset_name": "computer",
    "content": "Not executed: an earlier computer action in this turn failed.",
    "is_error": True,
}
```

`block` is the skipped call, so each of the two results carries its own `tool_use_id`. His reply then holds four results.